**I've built an `AgentDefinition` called `researcher` in Python. Where does it get plugged in, and why do I see `"Task"` in an example allowlist?**

Register it by name in the `agents` field of `ClaudeAgentOptions`, the configuration object of the Claude Agent SDK for Python. The field is a dict from a name to the sub-agent's definition.

```python
from claude_agent_sdk import ClaudeAgentOptions

options = ClaudeAgentOptions(
    mcp_servers={"myserver": my_server},
    allowed_tools=["mcp__myserver__tool_name", "Task"],
    agents={"researcher": researcher},
)
```

`Task` is the tool through which sub-agents, the main agent's workers, are spawned. That is why the example in Anthropic's Agent SDK workshop puts `"Task"` in `allowed_tools` next to the custom tool `mcp__myserver__tool_name`, which comes from `my_server`, a server made with `create_sdk_mcp_server`.